Restaurant owners who use a kiosk-menu builder tend to feed its coding agent in fragments: combo meals first, then a remark about lunch hours, then a reminder not to alter receipts. The developer wants fewer exchanges and better results.

Claude Opus 4.8 is more autonomous than prior models, so a complete opening message helps maximize its performance. When user interactions are limited, the first human turn should give the task, the intent and the relevant constraints clearly and accurately. The builder can collect them in a form and send one brief:

```text
Task: add combo meals to the kiosk menu.
Intent: speed up ordering at lunch.
Constraints: show combos from 11:00 to 14:00 only; leave the receipt layout unchanged.
```

Vague or underspecified requests revealed over several turns tend to lower token efficiency on Claude Opus 4.8, and sometimes performance too.